Kwame pushes a four-line fix to a Go service, and the **Claude Approvals** check fails with the title **No rule applies to "src/app.go"**. Nobody has objected to the change.

The cause is in the enforced policy, `.claude/approvals.yml`:

```yaml
  - purpose: "Large source changes take two people."
    paths: ["src/**"]
    if: "pr/files_changed > 20"
    verdict: { claude: comments, seats: 2 }
```

This rule covers `src/app.go`, since it matches the path, is enforced, and has a `verdict`. Its `if` condition is false for a small pull request, though. Claude Approvals fails the check when the condition is false in every rule that covers a changed file and that file isn't protected, meaning it isn't one of the files that control review, such as the policy file.

The fix is a root rule with `paths: ["**"]` and no `if` key, merged into the default branch. Open pull requests get it from their next evaluation.